**Getting your `ca.crt` onto an MCP tunnel**

When a Claude Enterprise MCP tunnel needs to trust your own certificate authority (CA), the CA's certificate has to be added by someone with the Owner or Primary Owner role. Hand that person `ca.crt`, and keep the CA key secret. In claude.ai, the Owner goes to https://claude.ai/admin-settings/tunnels, which is **Organization settings > Tunnels**, opens the page for the tunnel, and supplies the file through **Add certificate**.